**`null`, `nil`, `''`: which of these let the Claude client use my environment variables?**

In the Anthropic PHP and Ruby SDK releases for API version `2026-10-21`, the environment and the profiles on disk are consulted only when you pass no credential. Pass one, and the client uses it with no fallback. A PHP `null` or a Ruby `nil` counts as not passed, so either leaves the lookup open.

The PHP empty string is the trap, since it counts as passed:

```php
$client = new Client(apiKey: '');
```

This client does not pick up `ANTHROPIC_API_KEY`, even when the variable is set, and it sends no credential at all. If your PHP config yields `''` for a missing key, convert it to `null` before building the client.